Holding the Owner role in Claude, or the Admin role in Claude Console, is one of two conditions for letting an Identity Provider (IdP) drive an organization's membership. The other is a finished single sign-on (SSO) setup, meaning that domain verification is done and SSO is configured with the IdP. Once both conditions are met, the organization can go on to configure Just-in-time (JIT) or SCIM provisioning.